A person who keeps business finances in MYOB and wants to check how the business is performing while talking with Claude can find a plugin for that in the Claude plugin marketplace. The listing is named MYOB, and it describes its aim as "Understand your MYOB business finances with Claude." A note on the listing says that this feature is currently in beta.